The month-end-prep skill in Anthropic's small-business plugin has two labels for records that appear on only one side when processor settlements are matched with ledger deposits. A settlement that exists with no ledger deposit is flagged as "missing in the ledger." A ledger deposit that exists with no settlement is flagged as "deposit not in processor data."